Volunteers building a beach cleanup coordination app keep a pinned chat message with starter links for anyone working on its Claude features. The documentation entry says docs.claude.com, and a new contributor asks why clicking it leads to a different address.

The documentation moved on November 19, 2025, when Anthropic launched a new documentation platform at platform.claude.com/docs. The move placed the docs side by side with the Claude Console, which lives at platform.claude.com, to provide a unified developer experience. The previous site, docs.claude.com, was announced as redirecting to the new location, which explains what the contributor saw.

The pinned message can be updated to two entries on one domain:

```
Claude Console: https://platform.claude.com
Documentation:  https://platform.claude.com/docs
```